An infrastructure developer for a weather-data API is scripting a group of Amazon EKS nodes meant for agent-written code. She has installed gVisor on them and wonders what names to use and whether to write a RuntimeClass herself.

Self-hosted Claude Managed Agents, with `platform` set to `eks` in `cma-values.yaml`, expects a node group prepared in three ways:

1. gVisor's `runsc` is registered as a containerd handler named `runsc`.
2. The nodes carry the label `cma.anthropic.com/sandbox-node=true`.
3. The nodes carry the taint `cma.anthropic.com/sandbox-node=true:NoSchedule`.

The RuntimeClass is the chart's job: it registers one named `gvisor` against that handler. Her script covers the handler, the label, and the taint. The cluster also needs the upstream Agent Sandbox controller with its extensions and a network plugin that enforces NetworkPolicy.